A bioinformatician has a Linux workstation with many cores, an NVIDIA card, and folders of very large sequencing files. He has been subsampling the files so that Claude can analyze them, and he wants the whole machine put to work.

Claude Science offers remote control, a way of connecting a machine by running one command on it. Connecting a Linux computer or an Apple silicon Mac this way lets code use all its cores and memory, use its GPU, and read large files from your folders. On Linux, he answers yes when setup asks about an NVIDIA GPU. A Mac's GPU needs extra setup.

With remote control, code runs in a sandbox instead of a virtual machine. The sandbox helps keep the computer and data safe by limiting which files and sites the code can reach.